A site on a hosting service's shared domain can't serve as the address under which you publish a Linked billing app (Claude Platform OAuth, beta). You need your own domain, along with the ability to change its DNS records; that ability is unnecessary only when your organization proved the domain earlier. These requirements apply to the app's homepage, which the Claude Console lets you enter in two places: the app's **Appearance** tab, or the checklist step **Prove your domain** on the app's page.